**Why two identical-looking tag values can differ**

Two project tag values can look the same on screen and still be distinct, which happens when each uses a different Unicode form of the text. Capitalization separates values as well: `Sales` and `sales` do not compare as equal. The cause is the exact match rule for project tags, a beta feature of the Claude Admin API. That rule also governs names, so an entry in `tags` refers to a tag key only when it reproduces the key's `key`, case included.